**I was hoping to script our whole Claude project tag setup, including creating keys. Can the Admin API do all of it?**

Some of it stays in claude.ai. In the project tags beta, the Admin API can't create tag keys or projects. An organization owner also handles these tasks on the tags page at `https://claude.ai/admin-settings/tags`:

* Archiving or restoring a tag key.
* Archiving or restoring a value on a tag key's list.
* Switching a tag key between **Predefined values only** and **Any value**.
* Making a tag key required on newly created projects.
* Allowing a tag key on chats and sessions, or requiring it on new ones.

Your script can read keys and values, add values, and set or remove tags on existing projects.